After retiring a prototype for grading homework, a developer archives its Claude workspace and then tries to remove the entry for the encryption key it used. The Claude Console won't allow it.

That entry is the record of a customer-managed encryption key (CMEK): the key itself lives in the company's key management service (KMS), and Claude keeps a record that points to it. **Delete encryption key** in the Claude Console deletes the record, and it is possible only while no workspace uses the key. Archived workspaces count, so archiving the prototype's workspace doesn't free the record. An attached key can't be removed from its workspace either.

When no workspace uses a key, deleting its record is allowed and can't be undone. It remains a different action from deleting the key in the KMS.